Students in a university robotics club share a small web app for reserving lab equipment. Kenji, the treasurer and the club's only programmer, needs members to sign in, stay signed in between pages, and sign out. The budget pages must also be closed to visitors who have not signed in. The club uses Auth0, and Kenji worries about copying an outdated approach.

According to its listing in the Claude plugin marketplace, the Auth0 plugin "guides you through login, logout, sessions, and protected routes — using current SDK patterns." Each item maps to one of his needs. Login and logout are signing in and out, sessions keep a member signed in, and protected routes are pages such as the budget that require authentication. The claim about current patterns for the Auth0 SDK (software development kit) speaks to his worry about old code.

Kenji can find the plugin and view its source from claude.com/marketplace/plugins/auth0.